The support lead at a code-review tool is drafting a welcome note for a bank that holds its own bucket. The draft promises, "Anthropic will email you about any safety matter, and our team will reply for you." Both halves are wrong.

When a customer holds their own bucket under Enterprise Frontier Safeguards (EFS) on Claude Platform, Anthropic doesn't notify that customer of a Safety Case. The company serving the customer, here the code-review vendor, also can't respond on the customer's behalf.

The corrected note tells the bank to do two things itself. It sets up alerts for new files, and it answers a Safety Case with a response file. If the bucket is on Google Cloud Storage, the response file goes in the customer's own folders. A Safety Case has a 7-day response period.